An agent that collects farmers' market schedules exists in two versions, one per language. Its developer wrote a function that rejects unrelated sites, but the function never fires because nothing connects it to the browser.

With the beta browser toolset in Anthropic's Python and TypeScript SDKs, a URL policy is handed to the driver when the driver is constructed. The driver here is `MyBrowser`, a subclass of `BetaAbstractBrowserToolset20260801` that forwards its options to the base class. Python splits the policy's imports across two modules, while TypeScript takes both from one. The SDK then runs the policy before each `navigate` to a URL.

```python
from anthropic.tools import ToolError
from anthropic.tools.browser import BetaURLContext

browser = MyBrowser(backend, url_policy=url_policy)
```

```typescript
import { type BetaURLContext, ToolError } from "@anthropic-ai/sdk/helpers/beta/toolsets";

const browser = new MyBrowser(backend, { urlPolicy });
```